Claude Duet supports plugins, and the small business plugin is one example. Beyond letting you add plugins, it can suggest ones that fit the work you do. Claude Duet itself is a research preview of Claude that you message like a person. It is available by invitation on Pro, Max, and Ultra plans in the US, India, Indonesia, Brazil, and Japan, and its features can change during the preview.